No failure arrives for a Claude Managed Agents (beta) session that a self-hosted worker never claims: the session simply remains queued and keeps waiting. To find out why, read the environment's queue state with `GET /v1/environments/{environment_id}/work/stats`, called from your monitoring tooling rather than the worker host. Two fields in the response matter here. Backlog appears in `depth`, and worker liveness appears in `workers_polling`.